Dayo is three months into his first programming job. His mentor asked him whether the new payments module is safe, and he realized he has two separate worries: mistakes in the lines he wrote himself, and known holes in the free libraries he pulled in.

The Snyk Security plugin for Claude treats these as two different kinds of scan. SAST, which stands for Static Application Security Testing, analyzes source code for security vulnerabilities, so it applies to what Dayo wrote. SCA, which stands for Software Composition Analysis, detects vulnerabilities in open source dependencies, so it applies to the libraries he imported.

Since the two scans look at different material, answering his mentor's question means using both. The plugin's listing in the Claude marketplace names both as supported scanning types, and its tool list includes `snyk_code_scan` and `snyk_sca_scan`.